`MAX_THINKING_TOKENS=0`, `--thinking disabled` and the per-model thinking toggle are three Claude Code controls whose reach grew in version 2.1.166. From that release, each of them disables thinking on models that think by default via the Claude API. The flag form is:

```bash
claude --thinking disabled
```

Behavior on third-party (3P) providers was left unchanged.